**Running a command when a Claude Code subagent begins or finishes**

To have the main Claude Code session react at the moment a subagent starts or ends, add lifecycle hooks to `settings.json`. A subagent is a worker that Claude delegates a task to. The start of its execution triggers the event named `SubagentStart`, and its completion triggers the event named `SubagentStop`. If only certain kinds of agent should set off the hook, give it a matcher, which both events compare against the agent type name. Don't assume the same behavior for the `web-fetch` subagent, which is an exception.